**Service-account key, Claude Desktop on 3P, Vertex AI provider. What do I fill in?**

Choose **Cloud vendor profile** as the **Credential kind** in the **Vertex AI credentials** card, then enter three values:

- **GCP project ID**, such as `your-gcp-project`
- **GCP region**, for example `us-east5`
- **GCP credentials file path**, such as `/path/to/sa-key.json`

**Vertex AI base URL** is optional. The Google OAuth client ID, client secret and scopes fields are hidden for this credential kind, so there is nothing to enter for them. Keep in mind that with Google Cloud's Agent Platform (formerly Vertex AI), a service-account key is a long-lived secret that must sit on every device. It's the simplest way to start a proof of concept, but it isn't recommended for a broad rollout.